`skillScanningEnabled` in Claude Desktop on 3P (third-party mode, since version 3.1623.0) scans skills and plugins that users create or upload, but the app does not scan the following:

- plugins from marketplaces
- anything saved before the key was turned on
- files changed any other way, such as by a Code session
- skills in `.claude/skills` folders
- files named as PDFs, Office files, databases, lock files, or most media types
- most programs and archives, and files such as `.docm`, which bring a caution